`message.stop_reason` is the field that the Claude Cookbook's Pydantic tool use recipe (April 12, 2024) checks to learn whether Claude wants to call a tool. Here `message` is the object returned by `client.messages.create` in the Anthropic Python SDK. When the value is `"tool_use"`, the code takes the first content block of type `tool_use` and reads its `name`, `input` and `id`. Any other value means that `message` itself serves as the final response.

```python
if message.stop_reason == "tool_use":
    tool_use = next(block for block in message.content if block.type == "tool_use")
    tool_name = tool_use.name
    tool_input = tool_use.input
    tool_use_id = tool_use.id
else:
    response = message
```